**This pocket has no tolerance beside it, but the drawing's general notes give one. Does applying that note count as reading the drawing in claude-for-manufacturing, or as guessing?**

It counts as reading, provided the row cites the note. In the plugin's geometry estimate contract, every feature has a required `reading_basis` with one of four values: `printed_callout`, `general_note`, `from_text` or `unreadable_flagged`. The intake form, the contract emitted by `customer-inquiry-intake`, uses the same vocabulary. Your pocket would be `general_note`, and `source_ref` can hold the note number. The contract draws the line firmly: a general-note tolerance applied to a feature is reading, and "anything else is not a tolerance at all."